**`computer_toolset_20260801` takes no input schema**

`computer_toolset_20260801`, the toolset version of Claude Platform's computer use tool, is declared in `tools` without the input schema that other tools require. The tool is schema-less: the schema lives in Claude's model, and a request cannot modify it. A single entry is enough to provide all 17 member tools, including `screenshot`, `left_click`, `type` and `zoom`.

```json
{ "type": "computer_toolset_20260801" }
```

The entry accepts four parameters: the required `type`, plus the optional `configs`, `cache_control` and `allowed_callers`.